**Q: I'm hunting through a typed Anthropic SDK for the one class that configures a Managed Agents built-in tool, and I keep finding several. Which is the general one?**

There is a type per tool instead. In the typed SDKs, each entry of the `configs` array on `agent_toolset_20260401` (the per-tool overrides for the prebuilt Claude Managed Agents tools) is a member of a union, and the `type` field is the discriminator that tells members apart. The union has eight members, one for each built-in tool. Examples are `BetaManagedAgentsWebFetchToolConfigParams` for `web_fetch`, `BetaManagedAgentsWebSearchToolConfigParams` for `web_search`, and `BetaManagedAgentsBashToolConfigParams` for `bash`. Choose the member that matches the tool you are overriding. A single config type shared by all tools belongs to earlier SDK versions.